**Why thinking blocks go back unchanged when Claude uses tools**

A thinking block from Claude Sonnet 5.5 carries a signature and is tied to the conversation that preceded it. For that reason, a Claude API client that continues a tool-using conversation must return Claude's earlier turn without editing, filtering or reordering it. Keeping only the `tool_use` block would break this rule, since the `thinking`, `redacted_thinking` and `text` blocks belong in the history too. With the Anthropic Python SDK, the way to comply is to reuse the response's own block list as the message content:

```python
full_conversation.append({"role": "assistant", "content": response.content})
```